**We're sketching a proxy that relays Claude's output to browsers. What does the Claude Messages API send over the wire once streaming is on?**

Setting `"stream": true` on the request makes the API deliver the response incrementally as server-sent events (SSE). Every event carries two things, a named event type and a JSON payload:

```sse
event: message_stop
data: {"type": "message_stop"}
```

The sequence is fixed. `message_start` opens the stream. The content blocks follow, each sent as its own run of start, delta and stop events. After them come one or more `message_delta` events, and a single `message_stop` closes the stream. Your proxy should allow for several `message_delta` events instead of assuming exactly one, and it can treat `message_stop` as the last event.